A product manager at a small software company faces two jobs before a release. An engineer has handed over a set of code changes that need checking, and an older part of the app has never had any written tests.

Qlane, a connector in the Claude marketplace that tests apps in a real browser, lists three actions that fit:

- Turn a diff, the record of what changed in the code, into a test plan.
- Start a test run.
- Start a QA baseline, which explores the app and writes its test cases.

For the engineer's changes, she asks for a test plan from the diff and then starts a run. For the lack of written tests, she starts a QA baseline, because it produces the test cases by exploring the app.